**Q: I haven't run close-month yet and I'm curious how the HTML page is laid out. Which numbers get top billing, and where do the forecast and the loose ends go?**

Three figures are shown as stat tiles in the HTML artifact that the close-month skill of Anthropic's Small Business plugin produces: revenue, margin percent, and the midpoint of the 30-day cash forecast. Each tile carries its comparison as a context line. The full 30/60/90-day forecast is given a panel of its own. Reconciliation results and flagged items appear in a table. The last element on the page is a checklist of open items. Claude renders all of this as one HTML artifact, alongside the chat recap and the packet files.